**Q: Found a Managed Agents turn span with no parent, in a trace of its own. Did context get lost?**

Probably not. The Claude API gives an `anthropic.session.turn` OpenTelemetry span no parent, so that it starts a new trace, when the turn was started by something other than a session request, another thread's turn or a retry. The end of a workflow run is an example. The other two non-request triggers do have parents. If a turn on another thread starts this turn, or that turn's reply starts it, the parent is that turn's `anthropic.session.turn` span. A retry after a `session.thread_status_rescheduled` event has the same parent as the retried turn's span.